An e-commerce team wants its admin console to put a "set here" label beside each Claude setting for a Slack channel, identifying the exact channel or workspace responsible.

The `sources` field in the Claude Tag API (beta, Claude Enterprise organizations only) names the level behind each value. Four source types include an ID field:

| `type` | Origin | ID field |
| --- | --- | --- |
| `slack_channel` | The channel | `slack_channel_id` |
| `slack_workspace` | The workspace, or settings stored on its Grid | `slack_workspace_id` |
| `slack_parent_channel` | The parent that a code channel was started from | `slack_channel_id` |
| `slack_grid_channel` | The same channel under another Enterprise Grid workspace | `slack` |

The console must check `type`, since two types share `slack_channel_id`. It also needs separate handling for `slack_grid_channel`, whose `slack` field holds Slack's own `workspace_id` and `channel_id`.